# Writing negative tests for a preserved-thinking linter (Python, Claude API)

A linter that warns about history edits needs tests for the cases where it must stay silent. Preserved thinking on the Claude API applies a prefix check to each replayed `thinking` block, confirming that the conversation before it is unchanged, and some visible differences are not edits under that check. The fixture below covers a tool addition.

```python
before = [
    {"name": "get_order", "description": "Look up an order", "input_schema": order_schema},
]
after = before + [
    {"name": "refund_order", "description": "Refund an order",
     "input_schema": refund_schema, "defer_loading": True},
]

def test_unreferenced_deferred_tool_is_silent():
    assert lint(before, after, referenced={"get_order"}) == []
```

Here `lint`, `order_schema` and `refund_schema` belong to the project under test. The case passes because adding a tool with `defer_loading: true` leaves earlier thinking valid while nothing has referenced that tool. The `referenced` argument carries that condition, and the linter should apply the exemption only when the new name is absent from it.

Further silent cases to add:

- **Cache markers.** Take one request and produce three variants, with a `cache_control` marker added, moved and deleted. Marker placement anywhere in the request has no effect on the check.
- **Key order.** Serialize the same request with its JSON keys in two orders.
- **Number form.** Write one value as `1` in the first request and `1.0` in the second.
- **Content shape.** Send a message as a string, then as a single text block holding the same text.

A linter that compares raw bytes fails every one of these tests. Normalizing both requests first (stripping `cache_control`, parsing the JSON, unifying content shape) removes the false alarms.